Inference hooks, the Claude Enterprise feature for checking prompts against an organization's policy, is applied inside Claude's infrastructure and not on an individual's device. As a result, it doesn't rely on anything installed on employees' devices. The organization does host a server, which receives prompts from Claude and answers allow or deny.